**Where is the async flag on a tool definition?**

*I assumed I'd have to mark my slow custom tool as async somewhere in its definition for the Claude Messages API. I can't find the field. What's it called?*

There is no such field. With async tools (Claude Opus 4.8 and newer models), a custom tool keeps its usual `name`, `description` and `input_schema`. Here is a test runner that takes minutes and requires a `package` string:

```json
{
  "name": "run_tests",
  "description": "Run the test suite of one package. A run takes minutes.",
  "input_schema": { "type": "object", "properties": { "package": { "type": "string" } }, "required": ["package"] }
}
```

A call becomes async through your answer to it: a `tool_result` block with `status: "running"`, followed later by another `tool_result` for that call. The request must also declare the wait tool, `{ "type": "wait_20261101", "name": "wait" }`, in `tools`.